A tester at an online bookshop is tired of editing her Claude Code plugin's settings each time she moves between the copy of the backend on her laptop and the live one. The plugin-dev toolkit's reference on MCP (Model Context Protocol) server types calls the fix conditional configuration: the URL comes from an environment variable, so the file stays the same and only the variable changes.

```json
{
  "api": {
    "type": "http",
    "url": "${API_URL}",
    "headers": {
      "Authorization": "Bearer ${API_TOKEN}"
    }
  }
}
```

She sets a different value in each environment. The reference's example values are:

- Dev: `API_URL=http://localhost:8080/mcp`
- Prod: `API_URL=https://api.example.com/mcp`

The bearer token is read from `API_TOKEN` in the same way, which keeps it from being hardcoded in the configuration.